A consultant is using a third-party benchmark tool whose command line has `--model` and nothing for reasoning settings, yet his client wants those compared too. The eval-audit-and-sweep skill's sweep guide, from the "Picking the Right Model" workshop, describes what is usually the lightest-touch fix. Find the one place the harness calls the LLM by grepping for `litellm`, `anthropic`, `client.messages` or `completion(`. Add a few lines there that read the thinking and effort values from environment variables and merge them into the call kwargs. The sweep runner then sets those variables for each cell, meaning each model-and-setting combination. The patch stays confined to the agent-side call so that judge and user-simulator calls are unaffected. Environment variables are preferred over new CLI flags because they need no changes to the argparser.